Writing a handout for interns at a sports-statistics newsletter, Camille wants to describe what they will see when they first connect their laptops to Claude, so that nobody picks the wrong team area by accident.

The step is CLI sign-in with the `ant` tool:

```bash
ant auth login
```

The command opens a browser. On a first sign-in, anyone who belongs to more than one organization selects an organization, and then everyone selects a workspace. The CLI saves an access token on the computer for the workspace that was chosen.

Camille's handout therefore names the workspace the interns should click, because the token covers that one workspace only, and adds the organization name for interns who also belong to another. Switching workspaces or organizations later, and signing in on a computer with no browser, are covered under the CLI authentication options.